**The MCP validation checklist in plugin-dev**

The validation checklist in the plugin-dev plugin's mcp-integration skill has seven items for a Claude Code plugin that integrates a Model Context Protocol (MCP) server:

- The MCP configuration is valid JSON.
- The server URL is correct and accessible.
- Required environment variables are documented.
- Tools appear in `/mcp` output.
- Authentication works, whether by OAuth or tokens.
- Tool calls succeed from commands.
- Error cases are handled gracefully.